**The `body` and `body_truncated` attributes of `claude_code.api_response_body`**

`body` is an attribute of Claude Code's OpenTelemetry event `claude_code.api_response_body`. It holds the JSON-serialized Messages API response, including the id, content blocks, usage and stop reason. Claude Code emits it only in inline mode, cuts it at the content limit (60 KB by default) and redacts extended-thinking content. The companion attribute `body_truncated` is `"true"` when that cut happened. It is absent when nothing was truncated and also in file mode.

```bash
export OTEL_LOG_RAW_API_BODIES=1
```